# Remembered proxies when a device changes networks

A laptop running Claude Desktop on 3P often moves between a corporate network that has a proxy and a network that has none. Two components hold on to an earlier proxy across such a move.

The first is the agent, the Claude Code engine that the app runs for each session. After the app has been given a proxy for the inference endpoint (your gateway URL or provider endpoint), it remembers that proxy. If the operating system or its PAC (proxy auto-configuration) script later answers with a direct connection, a SOCKS proxy, or nothing at all, new sessions still receive the remembered proxy. They can therefore try to use a proxy that belongs to a network the device has left. Quitting Claude Desktop and opening it again clears the remembered value.

Local Code sessions get an extra test. When one is about to start and the current answer is a direct connection, the app drops the remembered proxy for that session if two things are true: the inference endpoint accepts a connection, and the proxy does not. The test applies only to direct answers, and it is not performed for a session started by a corporate launcher.

The second component is the built-in GitHub connector. Its server receives whatever proxy the app resolved at the time the server started, and it keeps that proxy. After a network change, the connector's tools can fail for this reason. The remedy is the same: quit and reopen Claude Desktop.